**`oidc.issuer`: accepted URLs on the Claude apps gateway**

`oidc.issuer` in `gateway.yaml` is the OpenID Connect discovery base of your identity provider. The Claude apps gateway accepts a value that begins with `http://`, but production deployments should use HTTPS. Loopback addresses are treated differently: the gateway's SSRF (server-side request forgery) guard rejects an issuer such as `http://localhost:8081` unless `CLAUDE_GATEWAY_ALLOW_LOOPBACK=1` is set in the gateway's environment.

```bash
CLAUDE_GATEWAY_ALLOW_LOOPBACK=1 claude gateway --config /path/to/gateway.yaml
```